Claude Fable 5.2 is open to all customers on the Claude API under the ID `claude-fable-5-2`. Claude Mythos 5.2, whose ID is `claude-mythos-5-2`, has narrower access: only organizations verified through Anthropic's verification programs can use it. The Cyber Verification Program is one such program. An organization requests Claude Mythos 5.2 access by applying to the program that covers its use case or by contacting its account team.